The night-shift analysts at a retailer complain that fixed alert limits on their dozen agents either ring constantly or miss odd behavior altogether. For an organization at this scale, Anthropic's Zero Trust for AI agents guide describes Enterprise-tier anomaly detection as statistical anomaly detection with tunable sensitivity. Statistical methods are applied to spot unusual patterns in agent activity. The team adjusts sensitivity to balance the detection rate against false positives. Anomalies are also correlated across multiple metrics instead of being judged one number at a time. This tier builds on the threshold-based alerts of Foundation, and it depends on the baselines of normal agent behavior that the organization has already established.